**So I prototyped a code-writing tool against the Claude API, and I love watching the file contents show up live. Production is going to be Microsoft Foundry, though. Do I lose that?**

You keep it. That live delivery of tool input is fine-grained tool streaming, and both Microsoft Foundry and the Claude API offer it through the Messages API, on all models. The way to request it is a streaming request in which your user-defined tool has `eager_input_streaming` set to `true`.

Carry your error handling over as well. The API neither buffers nor validates the input before streaming it, so the accumulated string can be invalid JSON, and a response that ends with the `max_tokens` stop reason can cut a parameter off midway. Parse defensively once the tool's content block closes.